Three records make up what an employment team can expect the plugin to keep: a leave register that comes with deadline alerts, a structure for investigation case files, and a practice profile covering handbook references, termination flags and jurisdictional footprint, meaning where the company has employees. This list is how the setup orientation describes the plugin's role to a new user. It appears in the cold-start-interview skill of employment-legal, a plugin in the GitHub repository anthropics/claude-for-legal.